**Same code, 400 on one account but not the other**

Q: My colleague's older Claude API account runs our Claude Sonnet 5.5 agent fine. My new account throws a 400 on the follow-up request after a tool call. The code is identical, and it edits an earlier message before resending the history. Why the difference?

A: The account creation date is the likely explanation. Claude Sonnet 5.5 binds each thinking block to its prefix, meaning the system prompt, the `tools` array and every earlier message. Accounts created on or after August 31, 2026 enforce that binding by default: replaying a thinking block after changing any part of the prefix returns a 400 error. Accounts created before that date get the enforcement only after opting in with the `thinking-binding-controls-2026-08-01` beta header. The replayed block mismatches its conversation on both accounts, so the fix is to stop editing earlier turns.